Looping over multiple alternatives in a chat completion has no purpose when the OpenAI SDK is calling Claude, because there is never a second alternative. Anthropic's compatibility layer for the Claude API returns a single item each time, which matches its rule that any `n` besides 1 produces a 400 error. That lone item lives in `choices[]`. Its position is given by `index` and the reason generation ended by `finish_reason`, and the layer supports both fields fully.